**How to search for tech jobs with Dice in Claude**

Dice has a listing in the Claude Marketplace, at claude.com/marketplace/plugins/dice, under the tagline "Find active tech jobs on Dice". It opens Dice's database of active tech jobs to conversational AI search, which means searching by talking with Claude in ordinary sentences. The workflow that the listing describes runs as follows.

1. **Add Dice.** The listing page carries an "Add to Claude" link, which opens in a new tab.
2. **Ask for what you want.** State the request in natural language. A job seeker interested in security work might write, "Find me cybersecurity jobs."
3. **Refine through chat.** Criteria are adjusted in the conversation itself. The same job seeker could follow up by saying that they are more interested in small companies than large ones.
4. **Go to the job.** The last step is to navigate from the conversation to real opportunities.

A tool is a named function that a listing makes available to Claude, and the Dice listing provides exactly one. Its name is `search_jobs`.

The listing presents this chat-based approach as an alternative to a conventional job site. In its words, a user can "Skip the complexity of traditional job board filters and narrow down your job search within Claude." The narrowing that a filter panel would normally handle is done by describing criteria and then revising them in later messages.